**Q: What does the `2` do in `store.search(user_embedding, 2)` from the Claude Academy Bedrock RAG lesson? Is it a distance cutoff?**

It is the number of results, not a cutoff. In step 5 of the RAG (Retrieval-Augmented Generation) flow in "Claude with Amazon Bedrock", this Python call searches the course's custom `VectorIndex` for the content most similar to the user's question:

```python
results = store.search(user_embedding, 2)
```

`store` is the `VectorIndex` holding the chunk embeddings, and `user_embedding` is the numerical vector generated from the question. The call returns the two most relevant chunks, ranked by relevance, and each comes with its cosine distance score. A lower distance indicates higher similarity to the query.